**Design note: latency instrumentation for an invoice tool built on the Claude API**

*Context.* The tool calls the Claude API from two places. Staff ask about invoices in a chat panel during the day, and a scheduled job summarizes new invoices overnight. The chat panel already logs its calls. The overnight job logs nothing.

*Decision 1: start from the logs that exist.* The chat panel records a timestamp for each call and the `usage` object that comes back with it. Reading those records bills nothing. We roll them up per task, so a question that takes several model calls shows up as one unit of waiting.

*Decision 2: put new timing code where it stays out of the way.* Timing code goes in the runner of our eval, the test suite that checks answer quality. For the overnight job, which has no logging of its own, the alternative is timing code behind a flag.

*Decision 3: keep two profiles.* The chat panel and the overnight job are different kinds of traffic, so each gets its own profile, its own ranking of candidate changes and its own report. A single figure that blends both would mislead. An application with only one kind of traffic would skip this split.

*Decision 4: write seconds only where something was timed.* The chat panel's report can quote seconds for today's waits because its timestamps supply them. Until the overnight job has been timed, its report contains no seconds. Any proposed change that has not been run and timed, on either path, is sized as largest, medium or small, so that nobody reads an estimate as a measurement.